A backend engineer named Tomasz has edited a helper in Anthropic's Rust SDK and wants to know, before pushing, whether the automated checks will pass. He also wonders whether running the tests will send traffic to the live Claude API.

According to the `CLAUDE.md` in the anthropic-sdk-rust repository, CI runs two scripts, so contributors should run them before they push:

```
./scripts/lint
./scripts/test
```

While working, it is fine to call the tools behind those scripts directly for a quick, targeted check. Tomasz can do that between edits and run the two scripts when he is about to push.

Nothing in a default run calls a real endpoint. A test that does call one is skipped unless an environment variable turns it on.